**Same company, two products, different key scope**

A publisher builds a crossword-hint app and a comics-translation tool in separate Claude Platform workspaces, and its staff also use Claude Enterprise. One developer must work out what a single company-held encryption key covers in each product.

With customer-managed encryption keys (CMEK), the answer follows the product. On Claude Platform, a key protects a workspace, and one key can serve several workspaces, so both apps can use the same key. Claude Platform on AWS and Claude Models on Google Cloud (Anthropic managed) follow this workspace rule too. On Claude Enterprise, a key protects the whole organization, and the organization can have only one key. Which data the key protects also depends on the product, so the developer should check coverage for Claude Platform and Claude Enterprise separately.